Nobody left at a weather-data startup remembers how its Kubernetes link to Claude was set up. The engineer cleaning up the cluster needs to delete the leftover keys without knowing their names.

For a Helm deployment of an MCP tunnel, the Claude Platform research preview feature that connects Claude to MCP (Model Context Protocol) servers, the names depend on the setup path. With programmatic access, the setup component created a single Secret named after the release. Without programmatic access, the team created `mcp-tunnel-token` and `mcp-tunnel-cert` itself. One command names all three, so it covers either path for a release called `mcp-tunnel`:

```bash
kubectl -n mcp-tunnel delete secret \
  mcp-tunnel mcp-tunnel-token mcp-tunnel-cert \
  --ignore-not-found
```

This is the last teardown step, after stopping the tunnel stack and archiving the tunnel in the Claude Console.